**Nobody on my team sent an interrupt, but a script ended and its calls came back as errors. What else could do that?**

Several things can. In a Claude Managed Agents session with async tools (beta), the server closes a script's open calls whenever it ends the script, and cases other than your interrupt include these:

* The agent chose to end the script.
* The server couldn't resume it.
* The open scripts of the thread together passed their memory limit.
* The session reached its budget, and one of the rules at the cap ended the script.
* An error of the kind that ends scripts occurred.
* A stop other than the budget failed the thread of a workflow run.

Calls that were waiting on you are closed too.